# One User or the Whole Account: Zoom Phone Communication APIs Compared

Zoom Phone calls, recordings, voicemails, texts and faxes can be read per user or across an account. The Classic OAuth Scopes reference in the Zoom plugin (part of Anthropic's knowledge-work-plugins repository) assigns these APIs to OAuth scopes, the named permissions of a Zoom app. The table sets the APIs of `phone:read` beside the account-wide ones that are listed under `phone:read:admin` and missing from `phone:read`.

| Data | Listed under `phone:read` | Listed under `phone:read:admin` but not `phone:read` |
|---|---|---|
| Calls | Get user's call logs, Sync user's call logs, Sync user's call history, Get call history detail, Get call log details, Get call element, Get User AI Call Summary Detail | Get account's call logs, Get account's call history, List call logs |
| Recordings | Get user's recordings, Download a phone recording, Download a phone recording transcript | Get call recordings, Get recording by call ID |
| Voicemail | Get user's voicemails, Get voicemail details, Get user voicemail details from a call log, Download a phone voicemail | Get account voicemails |
| SMS | Get user's SMS sessions, List user's SMS sessions in descending order, Get SMS session details, Get SMS by message ID, Sync SMS by session ID, List user's opt statuses of phone numbers | Get account's SMS sessions |
| Fax | Get extension's fax logs, Download fax file | Get account's fax logs |

All three kinds of download, for recordings with their transcripts, voicemails and fax files, sit in the `phone:read` column. One lookup runs against what its name might suggest: Get recording by call ID does not mention an account, yet the reference does not list it under `phone:read`.